**Why an app shouldn't alter old messages in a cached conversation**

An app that rewords or otherwise modifies a message from an earlier turn before resending the conversation to Claude can see fewer tokens read from the cache on that request, visible as a lower `cache_read_input_tokens` in `usage`. The fix is to send past messages again in precisely the form they had the first time. The rule behind it is the exact-match requirement of prompt caching on the Messages API: cached text is read only if the earlier messages match exactly.